Building autonomous agents on Claude Platform with Claude Managed Agents means working with a feature that is still in beta. Managed Agents lets a developer define an agent (a model, system prompt and tools) and run it in sessions inside a sandbox. The beta is identified by a dated header value, and for Claude Managed Agents that value is `managed-agents-2026-04-01`.